Claude was asked to reword one button label in a newsletter builder's email template, and all five buttons changed. The Python handler had used the language's ordinary replace method, which swaps every match.

The `str_replace` command of the Claude API's text editor tool (`text_editor_20250728`) is stricter. It takes `path`, `old_str` and `new_str` and replaces exactly one occurrence. The handler returns an error when there are zero matches or more than one.

```python
def str_replace(path, old_str, new_str):
    text = path.read_text()
    matches = text.count(old_str)
    if matches != 1:
        raise ValueError(f"expected 1 match, found {matches}")
    path.write_text(text.replace(old_str, new_str))
```

The `path` here has already been resolved and checked against the project root, since the raw value is untrusted model output. The caller sends the error text back in a `tool_result` with `"is_error": true` so that Claude can recover.